**Create a Message Batch endpoint on Claude Platform on AWS**

Create a Message Batch on Claude Platform on AWS is a POST request to a regional host. It submits multiple Messages API requests to be processed together as one batch. The URL is:

```
https://aws-external-anthropic.$AWS_REGION.api.aws/v1/messages/batches
```

`$AWS_REGION` stands for the AWS region and forms part of the hostname. The path, `/v1/messages/batches`, is the same one used on the Claude API at `https://api.anthropic.com`, so the host is the part of the URL that changes.